**Reusing a feedback analysis process without re-explaining it**

Teams that analyze user feedback on a regular basis want consistent results without describing their process to Claude each time. Their data sources, methodology and preferred output structure can be captured once and reused. In the Claude app this is done with a skill, which packages instructions, templates and preferences together. A request can begin, "Help me create a skill for analyzing user feedback," followed by a list of what the skill should capture.